**Pull request: narrow the reach of the refactoring agent**

*Summary.* Our Claude Managed Agents (beta) setup script in C# created a `claude-opus-5-6` refactoring agent with more access than its work calls for. The job needs no web access, so this change removes the extra access.

*Change 1: web tools disabled.* Web fetch and web search should be on only for jobs that need the web. The agent toolset type, `BetaManagedAgentsAgentToolset20260401Params`, has a `Configs` list for settings that apply to one tool, and both web tools now appear there with `Enabled = false`. `DefaultConfig`, the property for toolset-wide defaults such as the permission policy, is untouched.

```csharp
var toolset = new BetaManagedAgentsAgentToolset20260401Params
{
    DefaultConfig = new() { PermissionPolicy = new BetaManagedAgentsAutoPolicy() },
    Configs =
    [
        new BetaManagedAgentsWebFetchToolConfigParams { Enabled = false },
        new BetaManagedAgentsWebSearchToolConfigParams { Enabled = false },
    ],
};
```

The object still reaches `client.Beta.Agents.Create` through `Tools = [toolset]`.

*Change 2: plain limited networking.* The environment's `BetaLimitedNetworkParams` previously set `AllowedHosts`, `AllowPackageManagers` and `AllowMcpServers`. Each of those is meant for jobs that require it, and this job requires none of them.

```csharp
var environment = await client.Beta.Environments.Create(new()
{
    Name = "refactor-env",
    Config = new BetaCloudConfigParams { Networking = new BetaLimitedNetworkParams() },
});
```

*How to roll it out.* Agents persist and are referenced by ID, so the setup script runs once and stores the IDs it gets back. The service that starts sessions reads those stored IDs and creates no agents or environments of its own.

*Follow-up.* The recommended arrangement is to define the agent and the environment as version-controlled files and sync them with `ant apply`. A later pull request will move both definitions there.